**Publishing to the directory**

The directory is where people find MCP servers in Claude, where they appear as connectors. An MCP server is a program that gives Claude tools it can call. To publish one, its developer submits the server for review. This step comes once the server has a public URL. It differs from adding a connector by URL, which puts the server in your own Claude account as a custom connector.